The developer of a tabletop game-master bot tidies history after each summary. His code trims stray text from recent messages, drops one off-topic player message at the boundary, and repeats the last summarized message for continuity. Requests to claude-sonnet-5-5 then have trouble with the earlier thinking.

Each of those edits breaks a condition of Claude API compaction (beta, header `compact-2026-09-04`) on models with preserved thinking, which check thinking blocks against the conversation that produced them. The kept turns, meaning those after the compaction block, must come directly after the summarized messages and go out exactly as stored in history.

He removes the cleanup step. No kept message is edited, no summarized message is sent a second time, and nothing is skipped or inserted between the last summarized message and the first kept one. The request holds the block, then the untouched kept turns, then the new player message.